**Q: Fable 5.1 vs. Fable 5 at Jane Street: how big was the gap?**

Claude Fable 5.1 improved on Claude Fable 5's score by 32% on Jane Street's internal agentic coding evaluation, according to Anthropic's case study on the trading firm. The test is Jane Street's own. The firm built it as a harder evaluation after models outgrew its earlier internal tests, which grade an agent's work on quality, accuracy and trustworthiness against work Jane Street's engineers have already done. The case study lists the +32% result as one of its two headline figures.